Preserved thinking, found on models such as Claude Opus 5.5 and Claude Fable 5.2, affects how a Claude API application resends history. Return assistant turns exactly as you received them, thinking blocks included. Dropping those blocks can make the request fail or cost more output tokens. Turns that you keep after a compaction's summary are a separate case with their own rules on when to send thinking back and when to remove it, and such a request can still fail.